**Q: We monitor everything with Prometheus. Is there a ready-made rule for missed scheduled agent runs on self-hosted Claude Managed Agents, or do I write my own?**

A rule ships with the release. It's called `CMAScheduledRunsMissed`, and it alerts you when a scheduled run starts no session. Set it up in this order:

1. Send your server's metrics to Prometheus.
2. Load `CMAScheduledRunsMissed` from `monitoring/prometheus-alerts.yaml`, found in your release's archive.

When the alert fires, look for `deployment_id` in the server's log to identify the scheduled deployment involved. The rule concerns runs that never start a session. To confirm that a started run finished its work, read the session history.